Granting Claude API access to all Azure workloads that share a single app registration means matching the calling identity's client ID, which a v2.0 Microsoft Entra token carries in `azp`. That breadth disappears with a managed identity: no other identity has the same `azp`, so the match selects just one. Authorizing one specific managed identity is also the default behavior of an Anthropic federation rule, which does it through the object ID claim, `oid`.